A contractor named Tomás is writing his first Terraform block to look up a tunnel's certificates for a client that uses Anthropic's platform. He wants the shortest configuration that will work and asks what he cannot leave out.

In the Anthropic Terraform provider, the `anthropic_beta_tunnel_certificates` data source has exactly one required argument, `tunnel_id`. It is a string holding the ID of the tunnel, and tunnel IDs have the form `tnl_...`. This value tells the data source whose certificates to list.

```hcl
data "anthropic_beta_tunnel_certificates" "client" {
  tunnel_id = "tnl_..."
}
```

Tomás replaces the placeholder with the client's actual tunnel ID. The other three arguments, `betas`, `include_archived` and `max_items`, are optional, so the block is complete without them. The results appear in the read-only `items` list.